A startup and a regulated enterprise don't sound alike, so a job posting should be written in the voice of the company doing the hiring. When the right voice isn't clear, Claude is directed to ask the user or work it out from existing materials it has come across. This tone principle comes from the Job Post Structure Guide, a reference file of the job-post-builder skill in Anthropic's Small Business plugin.